Minutes before a museum's virtual lecture, the on-call engineer tests the embedded meeting and is told that the credential his server generated is not valid. He needs a short list of suspects.

For a Zoom Meeting SDK "Invalid signature" failure, the Meeting SDK Signature Playbook in the Zoom plugin for Claude names four common causes:

- a wrong secret
- a wrong `mn` format, where `mn` is the meeting number
- an expired `exp` or `tokenExp`
- generating the signature for role=1 but joining, or vice versa

He can work through them in turn. First he confirms which secret the server uses, then checks that the meeting number is digits only. Next he compares the expiry values with the server's time, allowing for clock skew. Finally he verifies `role`: `0` is for joining as attendee and `1` is for starting as host.